Changes made in a git worktree are still on disk after Claude Code declines to use that directory as an isolated checkout. Since the folder might contain work, Claude Code keeps it in place. Recover whatever you need from it before you recreate the worktree, in cases where recreation is the fix. This behavior applies to directories rejected by the git identity check, which Claude Code reports as `Refusing to use <path> as an isolation worktree`.